# Glossary: the vocabulary of a browser agent with no tool runner

These terms apply to the beta browser toolset class in Anthropic's Python and TypeScript SDKs, which connects Claude's browser use tool to a browser that you operate.

**Driver.** Your subclass of `BetaAbstractBrowserToolset20260801`. It performs the browser actions.

**Member.** A single browser action that a driver implements, such as `navigate`. When Claude requests one, that request is a member call.

**Tool runner.** The SDK component that can run the agentic loop for you.

**Manual loop.** Code that replaces the tool runner. It sends the driver in `tools`, picks the member calls out of Claude's response, and gets each answer from the driver's `tool_result` method, which TypeScript names `toolResult`.

**Batch actions.** The part of the browser use tool that requires execution to halt at the first call that fails. A manual loop has to apply this requirement itself.

**Skipped call.** A call that comes after a failed call in the same turn. It receives an answer but never executes.

**Not-executed reply.** The error `tool_result` that a skipped call gets. It names the call's `toolset_name` and reads "Not executed: an earlier action in this turn failed." A manual loop and the tool runner send this same reply.

**Early start.** A tool runner option that lets a browser call begin while Claude's response is still streaming.

**`MyBrowser`.** The driver class in Anthropic's advanced example, which gathers the main parts of driver writing into one class and runs it under the tool runner with early start. It has `navigate`, `screenshot` and `left_click`, plus the state report. Its URL policy is illustrative only.

**State report.** The method `_browser_state` (`browserState` in TypeScript). No driver can do without it.

**`backend`.** In that example, a stand-in for your own wrapper around a browser automation library such as Playwright.